**A timestamp at the top of the system prompt**

Every request from a Claude API assistant repeats identical instructions and tool definitions, and each repeat shows up on the bill. The instructions also open with the current time. Two changes fix this. The time value, being dynamic, moves down into the user turn so that it no longer sits above the cache breakpoint, the point where the reusable prefix ends. The remedy to enable first for the repeated billing is prompt caching in its automatic form.